**`anthropic_beta_agent`: destroy is irreversible**

`anthropic_beta_agent` defines a Claude Managed Agents agent in the Anthropic Terraform provider and calls a beta API. Running `terraform destroy` on it archives the agent for good, and the agent's deployments are archived in the same step. There is no undo. Any deployment worth keeping must be moved to a new agent first. Some of the provider's resources have deletion protection, on by default, and while it is on the destroy stops with an error instead.